`resources` can list several `github_repository` entries for a single Claude Managed Agents (beta) session, one entry per repository. Whatever is listed stays attached for as long as the session lives, and a different selection of mounted repositories requires a new session. The TypeScript example mounts a frontend and a backend together:

```ts
resources: [
  {
    type: 'github_repository',
    url: 'https://github.com/owner/frontend',
    authorization_token: process.env.GITHUB_TOKEN,
  },
  {
    type: 'github_repository',
    url: 'https://github.com/owner/backend',
    authorization_token: process.env.GITHUB_TOKEN,
  },
],
```